**Granting a developer workspace access with Terraform**

A colleague with the developer organization role joins a project and needs to get into its Claude workspace. In the Anthropic Terraform provider, that grant is an `anthropic_workspace_member` resource, and destroying the resource later removes the colleague from the workspace. The same works for someone with the user role. Skip the step if the colleague is an organization admin or billing member: such people have a role in all workspaces, and the API rejects both additions and removals for them.